**Describing the result and describing the route**

A prompt author who wants more control over Claude can describe what the finished output should look like, spell out the steps the model should take to reach it, or do both. Professional applications often combine the two in their prompts. The first approach is known as quality guidelines and the second as process steps, and together they make up the two main ways of being specific with Claude.